**Updated the agent definition. Is the worker restart optional?**

*I changed the tools on our internal MCP server and re-declared them on the agent. I assumed the long-running worker would notice by itself. Wrong?*

Wrong, you still have one step left. A Claude Managed Agents (beta) self-hosted sandbox worker that wraps an MCP server as custom tools lists the server's tools exactly once, when it starts. It performs no discovery afterward, and it can't add tools to a session that is running.

A change in the server's tools takes two steps, in this order:

1. Declare the tools again, either on the agent or on an idle session by updating the agent configuration.
2. Restart the worker so that it lists the server's tools afresh.

You've finished step 1, so restart the worker now.